**Do we have to switch on skill sharing ourselves, or is it already active in our Claude organization?**

That depends on your plan and configuration. Skills are packages of specialized knowledge and workflows for Claude, and the Skill sharing toggle controls whether members can share them with colleagues. On Team plans the toggle starts out on. On Enterprise plans it also starts out on, provided the organization hasn't already set a skills preference. The exception is organizations with HIPAA readiness or other regulated configurations. For those, both skills and skill sharing begin in the off position, and an admin can enable them.